**Three parts of our product need Claude Managed Agents session events: a live chat pane, a nightly report job, and a backend that reacts when a session's state changes. Same mechanism for all three?**

No, each one maps to a different delivery method. The chat pane should use Server-Sent Events (SSE) streaming at `GET /v1/sessions/{id}/events/stream`, which delivers events in real time over a long-lived connection. The nightly job fits polling: `GET /v1/sessions/{id}/events` gives a paginated list of events and returns right away. The backend fits webhooks, where Anthropic POSTs session state transitions to an HTTPS endpoint of yours that is registered in the Console. Webhook payloads are thin and hold IDs only, so they signal a transition without carrying the event content.